A data engineer's Python service has collected glue code. One helper converts tool objects before each Claude request, and another rebuilds every reply by hand so that it can be sent back as a parameter.

Version 1.5.0 (2026-09-10) of the Anthropic Python SDK addressed both. It began accepting tool objects directly in `messages.create`, `parse`, `stream` and `count_tokens`, so she can pass them to those methods without her converter. It also added `Message.to_param()` and, for the beta type, `BetaMessage.to_param()`:

```python
param = message.to_param()
```

Here `message` is a `Message` or a `BetaMessage`.

Credential handling changed as well. Version 1.5.0 added `CredentialsError` and `IdentityTokenFileError`. Her service fetches tokens with async code, and support for async credential token providers came one release later, in version 1.6.0 (2026-09-15). Moving to 1.6.0 or later covers everything on her list.